# Version notes: how several Claude Code errors behaved in older releases

A Claude Code installation may not show an error as it's currently described, because these behaviors changed over time.

**Before v2.1.216: ultrareview size refusals.** Ultrareview is the cloud review started by `/code-review ultra` or `claude ultrareview`. Its `Diff is too large for ultrareview` message once showed only raw diff statistics. It now names the limits in effect (500 files and 8,000 lines in the documented example), your diff's size, and the files with the most changed lines. Pull requests face identical limits, with a message that starts `PR #<N> is too large for ultrareview` and states the PR's file and line counts.

**Before v2.1.236: near matches in the command menu.** Pressing `Enter` while the menu listed a close match for the typed name ran the match. The typo `/hepl` therefore ran `/help`. An interactive terminal session now answers `Unknown command: /hepl. Did you mean /help?`.

**Before v2.1.257: unlimited stream-json buffering.** A `claude -p --input-format stream-json` run accumulated input that had no newline without any cap, and its memory use rose until the process crashed or was killed. It now exits with code 1 once that input passes 268,435,456 characters.

**Before v2.1.273: cloud sessions and unmatched names.** Cloud sessions and cloud scheduled tasks responded to an unmatched `/` name with `Unknown command`.

**Before v2.1.274: forwarding to Claude.** Only cloud sessions and cloud scheduled tasks sent an unmatched name to Claude as a normal message. Every session other than an interactive terminal session now does so, apart from a built-in command that can't run there, which is reported as unavailable.